**Corrections to a draft wiki entry on self-hosted Claude Managed Agents**

An engineer drafted an internal summary of self-hosted Claude Managed Agents, the option in which a company runs the Managed Agents service and its sandboxes on its own infrastructure. An editor marked four sentences.

> "One secret secures the whole deployment."

There are three credentials, and each authenticates its own thing. The server API key is for requests to your server. The inference credential is for the model calls that the server makes to your inference provider. The environment key is for one environment's work queue and that environment's sessions.

> "Our apps keep sending their Claude API key, just to a new address."

A Claude API key is what an application uses with the hosted service that Anthropic runs. For a server that you run, the server API key plays that role, so applications authenticate with it instead. A Claude API key can still be present in the deployment as the server's inference credential.

> "Anyone can grab the download."

Access is by request, and your Anthropic account team is the contact. Members of a Claude Console organization that already has access sign in at https://platform.claude.com and switch to that organization.

> "License: to be determined."

The server software is licensed under the "Software License Agreement: Claude Managed Agents Server." Link to https://www.anthropic.com/legal/self-hosted-managed-agents-license so that readers can see the text.